The satisfaction ask is the last closing item in Anthropic's `k12-lesson-differentiation` skill. Claude asks whether the teacher is satisfied with all four artifacts, the teacher plan and the three tier documents, or wants changes. The skill says not to skip it on any output turn, revisions included. Step 6, titled Complete, depends on the answer: the skill is finished when the teacher has confirmed satisfaction with all four documents.